An infrastructure engineer at a game studio sends Claude Code traffic through a gateway to a company proxy that enforces per-developer rate limits. She noticed that one heavy user seemed never to hit his limit, because a refused request simply moved on to the next upstream server in the list.

Claude Code 2.1.267, released September 9, 2026, changed this for gateway upstreams configured with `forward_user_identity`. When a developer's email was forwarded and such an upstream answers with a 429 status, the gateway began returning that 429 to the developer as-is instead of failing over to the next upstream. The purpose of the change was to make the proxy's per-user limits hold. It applies to developers whose email was forwarded, so those developers see the 429 themselves once they reach their limit.